The `event.isSessionError()` branch of a Java loop over a Claude Managed Agents stream has one job, which is to report the error. It should contain no `break`, because work can stay open after an error and later events may still arrive. With the Anthropic Java SDK's beta API (version 3.3.0 or later for iterating the stream directly), the loop moves on to the next event.

```java
for (var event : stream) {
    if (event.isSessionError()) {
        System.out.println("\n[Error]"); // work can stay open, so keep streaming
    } else if (event.isSessionStatusTerminated()) {
        break;
    }
}
```